Debate students prepare with an app that shows two-sided cards: the argument on the front and the evidence, word for word, on the back. The developer has been asking the model to write both sides, and suspects that some "verbatim" evidence has been reworded.

Claude API citations keep these two texts apart. When a document in a Messages API request has `"citations": {"enabled": true}`, a cited block's `text` holds Claude's phrasing of the claim, and each citation's `cited_text` holds the exact passage, which the API extracts directly.

```json
{
  "type": "text",
  "text": "the sky is blue",
  "citations": [{
    "type": "char_location",
    "cited_text": "The sky is blue.",
    "document_index": 0,
    "document_title": "Example Document",
    "start_char_index": 20,
    "end_char_index": 36
  }]
}
```

The front of the card takes `text` and the back takes `cited_text`. Because `cited_text` does not count toward output tokens, dropping the prompted quotes might also lower costs.